# Team memo: house rules for requesting Claude API credentials

To all engineers starting projects on Claude this quarter: four points come up repeatedly when people create a Developer API key, the secret that code uses to call Claude.

**Start with where your traffic goes.** Keys created in the Claude Console are for the Claude API. The search team reaches Claude through a cloud platform, so its engineers follow that platform's authentication steps and can skip the rest of this memo.

**A missing button isn't necessarily a bug.** Creating a key depends on having a role that permits it, and organization admins are also able to switch key creation off. When **Create key** is grayed out or doesn't appear, message an admin, who can look into which of the two applies to you.

**Leave Not linked alone.** The **Linked account** setting determines who a key acts as. Selecting **Not linked** creates a legacy workspace key, which isn't meant for new integrations. New work uses a personal key or a service account key.

**Choose Organization scope knowing what it requires.** **Scope** is the workspace a key works in. A service that touches only our staging workspace should have that workspace as its scope. A service that needs several workspaces should use **Organization**, and it then has to send the `anthropic-workspace-id` header, naming a workspace, on every Claude API request. Include that header work in the project plan.